**Claude's regulatory-tracking legal artifact**

The regulatory-tracking artifact is one of the ready-made, editable templates in Anthropic's Claude for legal teams. It starts from the user's description of what the company does and where it operates. Claude then places upcoming laws and regulations on a timeline grouped by topic, gives each one a score for its impact on the business, and links every development to its official source.